**Google Workspace as an identity provider for Claude**

An identity provider is the system that a person signs in through when an organization uses single sign-on (SSO). Google Workspace can fill this role for Claude, and it can also handle automated user provisioning. The arrangement covers Team plans, Enterprise plans and Console organizations, with the condition that a Console organization has a parent organization.

Three things must be in place before configuration begins. On the Claude side, the person doing the setup holds the Owner or Primary Owner role on a Team or Enterprise plan, or the Admin role in a Console organization. On the Google side, Super Admin access to Google Workspace is required. Finally, the organization's domain has to be verified in its Claude settings.

The connection is a custom SAML app created in the Google Admin console, and it depends on values that Claude provides: the ACS URL, the Entity ID and, where SCIM provisioning is used, the SCIM credentials. All of them appear in the WorkOS setup flow inside the Claude organization's settings. Support does not supply them. The admin starts that flow first and leaves it open next to the Google Admin console.

One field in the SAML app determines identity. At each SSO sign-in, Google sends the address held in the app's `email` attribute, and that address decides which Claude account the person lands in. Because the email address on an existing Claude account cannot be changed, a different address leads to a different account. If Google begins sending new addresses after an email domain change, users find themselves in new, empty accounts.